**Rows with no Slack channel**

Not every row can be traced to a Slack channel in Get Per-User Cost, the legacy endpoint `/v1/organizations/analytics/user_cost_report` for Claude Enterprise plans. Usage logged before channel attribution was enabled has none. Some usage of Claude Tag, the Claude product in Slack, has no channel recorded, and anything that happened outside Slack has none either. All rows show null when the channel dimension was not requested, so `group_by[]` must include the field's name, `slack_channel_id`.